Adding a custom header to a Java client for the Claude API does not force the key into the code. Take a key that is not scoped to one workspace: the client needs the `anthropic-workspace-id` header, yet its credentials can still come from the environment. The Anthropic Java SDK allows both at once because `fromEnv()` exists on the builder returned by `AnthropicOkHttpClient.builder()`.

```java
AnthropicClient client = AnthropicOkHttpClient.builder().fromEnv().putHeader("anthropic-workspace-id", "wrkspc_...").build();
```